**Prior-turn thinking: kept on Claude Opus 5.6, stripped on Claude Opus 4.1**

Prior-turn thinking blocks, the ones produced before the current turn of a conversation, are treated differently by the two models. Claude Opus 4.1 strips them. Claude Opus 5.6 leaves them in context, where they are counted as input tokens. Anyone migrating multi-turn Messages API code from Claude Opus 4.1 should expect this difference even though no request returns an error because of it.